A reference librarian helps run a question service over a collection of local history pamphlets. Patrons like Claude's summaries but want to read the author's own words behind a statement, not a paraphrase. The library's developer has been searching the pamphlets for similar wording after each answer, with mixed results.

The Claude API's citations feature returns those words directly. Citations let Claude reference the parts of a provided document that support its answer, and they are enabled by adding a `title` and `"citations": {"enabled": True}` (Python) to the document block. Each citation then carries a `cited_text` field, which holds the exact text from the document that supports Claude's statement. The developer can display `cited_text` beneath each claim, so a patron reads the pamphlet's original sentence next to Claude's summary of it.